**Rather than create a new app registration for Claude API federation, I'd like to reuse an old one from our tenant. Anything to watch for?**

Check which token version it produces. Microsoft Entra ID issues v2.0 tokens when the app registration serving as the Claude API audience has `api.requestedAccessTokenVersion: 2`. A reused registration that leaves `requestedAccessTokenVersion` unset gets v1.0 tokens.

To find out, request a sample token for that audience, decode it, and read the `ver` claim. A value of `1.0` means v1.0. Workload Identity Federation accepts those tokens too, but four parts of the setup differ from v2.0: the issuer URL, the **Token issuer** choice in the Claude Console's **Connect workload** wizard, the federation rule's `audience`, and the claim holding the caller's client ID.